Omar scripts everything at his biotech company, and he would like to switch on Claude in the firm's Google Cloud project from the command line before rolling it out in Excel.

According to the `claude-for-msft-365-install` setup guide for the Claude Office add-in, enabling Claude models on Vertex AI has to be done by hand, because accepting the EULA has no API. Omar opens the Model Garden page for his project:

```
https://console.cloud.google.com/vertex-ai/publishers/anthropic?project=<PROJECT_ID>
```

There he confirms that at least one model shows **Enabled** for his region: Claude Sonnet 4.5 or Claude Opus 4.5 (or newer), and for Outlook, Opus 4.7+ or Sonnet 5+. If the page says "Request access" instead, he clicks through, accepts the terms and waits for the model to be enabled. The guide tells Claude to make no API call until he confirms.